**Questions and answers: how Claude Cowork differs from Chat**

*What does Anthropic mean by an agent?*
In its guide to deploying Claude across an organization, Anthropic sets agents against conversational tools. A conversational tool takes a question and replies within a chat window. With an agent, the user states the result they want, and the AI works out the steps, executes them and produces something tangible across files and tools. Coding agents came first, the guide says, and teams beyond software engineering are now building specialized agents that transform their own work.

*What makes Claude Cowork more than a chat window?*
The guide's answer is agency. Claude holds context such as a brand voice, a data schema or an approval process across the whole task, which spares the user from explaining it again on each turn. It goes from spreadsheet to slides to memo as a colleague would.

*Does Chat still have a role?*
Yes. The guide recommends Chat for quick exchanges, meaning a question, a rewrite or a short brainstorm, since it is fast and conversational and involves no setup. Someone who walks into a long Slack thread cold, wants a claim sanity-checked before a meeting, or needs a dense PDF reduced to one sentence should use Chat.

*What does a business gain from Cowork?*
The guide lists four areas: speed, quality, scale, and capacity for work that was not being done. Its claims on speed are specific. Thirty minutes of call prep across CRM notes, email threads and call recordings drops to two, and a first-pass contract review that blocked a deal for a week happens the same afternoon.